**Thinking on Claude Fable 5 and Claude Mythos 5: one mode, one display choice**

Anthropic released two models on June 9, 2026. Claude Fable 5 (`claude-fable-5`) was its most capable model open to all customers; it required 30-day data retention and could not be used under zero data retention. Claude Mythos 5 (`claude-mythos-5`) went to Project Glasswing participants. Both handled thinking, the reasoning a model does before it answers, by the same rules.

*The mode was fixed.* Adaptive thinking was always on, and no other mode existed. A request could not opt out, since `thinking: {"type": "disabled"}` was not supported on either model.

*Two techniques were rejected.* A manual extended thinking budget, in which the caller sets a token allowance for reasoning, produced a 400 error. So did assistant prefill, in which the caller writes the opening of Claude's reply.

*Visibility was the caller's choice.* The `thinking.display` field defaulted to `"omitted"`, matching Claude Opus 4.8, Claude Opus 4.7 and Claude Mythos Preview. An application that wanted readable summaries asked for them, as in this fragment of a Messages API request:

```json
{
  "model": "claude-fable-5",
  "thinking": {"display": "summarized"}
}
```

What came back was a summary. Neither model ever returned the raw chain of thought.

*History had to stay intact.* When a conversation ran for several turns on the same model, the application was to send earlier thinking blocks back exactly as it had received them, with no edits.